**Qualifying for zero data retention without an S3 bucket**

Your own use of Claude Opus 5.6 on Amazon Bedrock can qualify for zero data retention without an Amazon S3 bucket, provided you're eligible for Enterprise Frontier Safeguards. Two checks go to AWS. First, get confirmation that zero data retention is active on the account before depending on it. Second, where a bucket is connected already, find out whether Claude Opus 5.6 data is delivered to it. Separate requirements govern the Cyber Verification Program.